Complexity limits cap the schemas in a single structured outputs request on Claude Mythos Preview and models numbered 5.5 or lower. Additional internal limits apply alongside these three:

| Limit | Value |
| --- | --- |
| Strict tools per request | 20 |
| Optional parameters | 24 |
| Parameters with union types | 16 |

Only tools with `strict: true` count toward the first; non-strict tools are exempt. An optional parameter is any parameter missing from `required`, totaled over all strict tool schemas and JSON output schemas.